Reviewers on Priya's React team keep leaving comments about indentation and small lint errors in files that were changed during Claude Code sessions. She wants the cleanup done before review.

The claude-automation-recommender skill, from the claude-code-setup plugin, has two patterns for JavaScript/TypeScript projects. Both are hooks, which are commands that run automatically in response to Claude Code events.

When the skill finds `.prettierrc`, `.prettierrc.json` or `prettier.config.js`, it recommends a PostToolUse hook on Edit/Write that auto-formats with Prettier, so code stays formatted without anyone thinking about it. When it finds `.eslintrc`, `.eslintrc.json` or `eslint.config.js`, it recommends a PostToolUse hook on Edit/Write that auto-fixes with ESLint, so lint errors are fixed automatically.

Priya's repository has `.prettierrc` and `eslint.config.js`, which match both patterns. The skill only recommends and doesn't modify files; the hook configurations belong in `.claude/settings.json`.